**`org_join_request_approved` (Claude Compliance API activity)**

`org_join_request_approved` is an activity type in the Claude Compliance API, returned by GET `/v1/compliance/activities`. It records that an admin approved a request to join an organization. The activity's object is named `OrgJoinRequestApproved`, and it carries an `actor` along with the optional fields `id`, `created_at`, `organization_id` and `organization_uuid`.